A boutique advisory firm hires a manager from a competitor, and its founder wants a brochure showing the manager's old track record, the returns of one slice of a larger portfolio, and results from some similar accounts. The SEC compliance checklist in Anthropic's Claude for Financial Advisors plugin, reflecting the rules as of July 2026, attaches a condition to each. Predecessor performance, the record brought from the earlier firm, requires that personnel and accounts be sufficiently similar and that disclosures be included. Extracted performance, the slice, must provide or offer to provide the results of the total portfolio it was extracted from. Related performance, the results of the similar accounts, must include all related portfolios unless the carve-out criteria are met. The founder needs to settle all three points before using the figures.